A seat upgrade on an annual Claude Team plan is prorated by the days left in the subscription year. In Anthropic's example, which uses US prices and excludes taxes, five Standard seats become Premium seats on April 1, with 275 days remaining. The cost is ($80 × 5 seats × 12 months) × (275 ÷ 365) = $3,616.44, charged on April 1 for the remainder of the subscription year.